The `result` field, present for each request in Message Batches API results, reports one of four outcomes: `succeeded`, `errored`, `canceled`, or `expired`. An `errored` result carries additional error information. Because every request in a batch is handled independently, no data leaks between requests, and a failure in one does not disturb the processing of the rest.